**Message threads and long-running async tool calls (Claude Messages API, beta)**

A message thread, enabled by the `thread` field on `POST /v1/messages` with the beta header `message-threads-2026-08-12`, stores a conversation on the server so later requests send only new messages. The storage is short-lived: a thread expires 5 minutes after its last request. An async tool call that runs for minutes can therefore outlive its thread. When that happens, the request delivering the call's late result (the result sent after the call finishes) returns a 404 error, and the application has to replay the conversation from its own copy.